**Q: I'd like some plugins to follow releases instead of every commit. Where do I configure that in bump-plugin-shas, and can I add the input now and commit the file later?**

Use the `tracking-config` input of the `bump-plugin-shas` action from anthropics/claude-plugins-community, and add both together. The input is an optional path, resolved from `$GITHUB_WORKSPACE`, to a JSON file committed in your own repository:

```yaml
tracking-config: .github/bump-tracking.json
```

The file lists the plugin names that track releases:

```json
{"releases-only": ["some-plugin", "another-plugin"]}
```

A path that is set but points to a missing or malformed file fails the whole run, so wire the file and the input in the same pull request. When the input is empty, which is the default, every entry tracks the upstream HEAD.